**Q: What would make a Claude API trace destination drop `user.id` and a batch request's `custom_id`?**

A HIPAA or FERPA data-handling restriction between an organization and Anthropic does this. Under such a restriction, OpenTelemetry destinations (where the Claude API delivers its spans) export metadata and nothing more, whatever their content mode says. A destination set to Full content, the mode that normally includes prompts and responses, still sends only metadata. Three further items are left out as well:

- `user.id`
- the `custom_id` of batch requests
- refusal categories

The restriction applies to destinations only. Spans that the Anthropic SDK emits in your application aren't affected by it.